**Q: Conditional Access keeps blocking sign-in for one of our managed MCP connectors in Claude Desktop because it wants a managed device. Any fix?**

Look at `managedMcpServers[].oauth.authFlow`, a subfield added in Claude Desktop v1.25927.0 (2026-08-04). It lets a managed connector sign in through the operating system's Microsoft Entra account broker, so Conditional Access policies that require a managed device no longer block the connector.

Broker sign-in applies on Windows and macOS. Devices that have no broker keep using browser sign-in, so the subfield does not change the sign-in method on those machines.